**How drains and overdue sessions are counted on a self-hosted runner**

A Kubernetes rolling restart sends `SIGTERM` and drains a Claude Code self-hosted runner. A session child process that the runner terminates in that drain did not succeed, and the runner was not at fault either. The same holds when a session reaches `--kill-session-after-min`, remains on the runner through the whole `SELF_HOSTED_RUNNER_MAX_LIFETIME_GRACE_MS` grace window that follows, and is then terminated. Operational terminations like these have their own Prometheus counter, `sessions_interrupted_total`. Self-hosted environments, which run Claude Code cloud sessions on your own hosts, are available as a public beta to Team and Enterprise plans.